**Surviving a long, quiet tool call**

During one long call, several minutes can pass with no event, and the Claude Managed Agents server can then end the stream with no error. Streams can also drop. The Python reference client for async tools handles both cases with a `while True` loop that waits 1 second and reconnects until the turn is over. It retries after most API errors as well. The exceptions are four HTTP statuses, 400, 401, 403 and 404, which it re-raises after catching `anthropic.APIError`.

```python
def should_reraise(error: anthropic.APIError) -> bool:
    return getattr(error, "status_code", None) in (400, 401, 403, 404)
```